**I've used `AnthropicVertex` for a while. Since the Anthropic-managed option is also on Google Cloud, I figure it takes Vertex-style requests. Correct?**

No. `AnthropicVertex` is the client for Claude on Vertex AI, now called Claude Models on Google Cloud (Google managed), and that offering has its own endpoints, its own request format and its own feature set.

Claude Models on Google Cloud (Anthropic managed) follows the Claude API instead. Request bodies, streaming, responses and the `anthropic-version` and `anthropic-beta` headers are all the Claude API's. The URL is the exception: it differs from the Claude API's, and the SDK client for this platform, such as the beta `AnthropicGoogleCloud` in Python and TypeScript, builds it from your configuration. Feature availability still needs checking per feature.